**Ticket template: request to add a remote MCP server to a Claude API integration**

Teams that track work in tickets can use this template whenever someone wants to connect Claude to a remote MCP server, meaning a third-party server that offers services and tools over the MCP protocol. The connection itself goes through the Anthropic MCP connector API. The fields follow the order in which the work is done.

**Server name and providing company:** ______

**Field 1. Server documentation reviewed?** Reading the documentation for the specific server comes first. Link the pages you read, and confirm that they describe this server rather than a similar one.

**Field 2. Authentication credentials in hand?** Confirm that you have the credentials the server requires. This field must be complete before anyone starts on the connection instructions in Field 4.

**Field 3. Security practices and terms reviewed?** Record who reviewed the server's security practices, who reviewed its terms, and whether the team trusts the server. Both reviews belong before the connection is made. If the server is not trusted, close the ticket without connecting.

**Field 4. Connection instructions followed?** The last step is to follow the server-specific connection instructions. The company that provides the server supplies them, so link that company's instructions here.

**Note for whoever approves the ticket.** Fields 1, 2 and 4 are the three steps for connecting to a remote MCP server: documentation, credentials, provider's instructions. Field 3 is the precaution that applies to every remote MCP server. File one ticket per server, because the instructions and the review are both particular to each server.